A game studio has a small service that generates dialogue for background characters. It sends prompts, streams replies and counts tokens, and does nothing more. The developer wants its credential to be unable to touch the uploaded files and Skills that other services share in the same workspace.

Workload Identity Federation exchanges an identity provider's JWT for a short-lived Anthropic token, and the federation rule's `oauth_scope` limits what that token can call. For this service the right value is `workspace:inference`.

That scope grants the inference endpoints in the rule's workspace: Messages (with streaming and token counting), Models, and the OpenAI-compatible chat endpoint. It is meant for workloads that only need to call Claude and never manage Files, Skills or other resources. If the dialogue service tried a Files or Skills request, it would receive HTTP 403.